A user who needs Claude Code will not get it from a Standard seat when the organization is on a legacy seat-based Claude Enterprise plan, because that seat type carries no Claude Code access. The fix is for an administrator to give that user the other seat type under this pricing model, which is the Premium seat.